Changing git's settings ends a Claude Code watch, which is Claude's ongoing work on your pull request, and `git push -u` and `git branch -u` are two commands that do so. You can still send your own commits to the remote in the middle of a watch by spelling out the remote and the branch, as in `git push origin <branch>`. Local commits that you leave unpushed may not stay local, because Claude's next push can carry them.